**Q: I forgot an extension when I built our allowlist, and Claude Desktop disabled it for several people. If I add it now, do they all have to reinstall?**

That depends on how each person installed it. After you add the extension to your Team or Enterprise organization's desktop extension allowlist, members who got it from the directory need to do nothing: the copy that Claude Desktop turned off comes back on the next time the app checks the allowlist. Members who installed it from an `.mcpb` file are in a different position. Their copy does not turn back on, and they have to install the extension again, this time from the directory in Claude Desktop.